Read the current page, check for another, then fetch it: those three moves repeat until a Claude API list runs out. In the Anthropic C# SDK, a `while (true)` loop expresses them, with a `break` when no page remains. Only the initial list call and the fetch are awaited. The check is not. The members behind the three moves are `Items`, `HasNext` and `Next`, and the pattern is called manual pagination.

```csharp
var page = await client.Messages.Batches.List();
while (true)
{
    foreach (var item in page.Items) { Console.WriteLine(item); }
    if (!page.HasNext()) { break; }
    page = await page.Next();
}
```